A workspace admin at a logistics firm is setting up Claude's access to Atlassian using a token with scopes. She skipped one field because the form called it optional, and now the setup won't save.

The skipped field is **Path prefixes** in the Claude Tag custom connector form. A connector on `api.atlassian.com`, Atlassian's gateway, can't be saved without path prefixes for one site, even though the form marks the field optional. The reason is that the cloud ID in a gateway request's path chooses which Atlassian site the request reaches. She finds her site's cloud ID at:

```text
https://<your-site>.atlassian.net/_edge/tenant_info
```

She then adds `/ex/jira/<cloud-id>/` and `/ex/confluence/<cloud-id>/` under **Path prefixes**, using that same cloud ID in both and writing it in lowercase, and clicks **Connect**.